**My coordinator is pinned to one inference geography. Can a couple of the subagents it delegates to be left unpinned?**

No. In a Claude Managed Agents (beta) multiagent setup, inference geography pins have to be uniform across the roster, which is the list of agents that the coordinator can delegate to. The pin is the `model.inference_geo` setting on an agent. Two arrangements are valid: the coordinator and every roster member carry the same value, or none of them has a pin. A pinned coordinator with some unpinned subagents is a mismatch, and so is an unpinned coordinator with a pinned subagent, or two agents pinned to different values. In your case, either give those subagents the coordinator's `inference_geo` value or remove the pin from every agent on the team.